Industry, size, tech stack and location are the four criteria by which a Claude user can assemble a prospect list of net-new companies, provided the right marketplace plugin has been added. A tech stack is the set of technologies that a company uses. The plugin whose Claude marketplace listing describes this kind of list building is the Common Room connector.